A website builder runs an agent for each customer's site in a separate container. To get things working quickly, a developer copied the dispatcher's whole set of credentials into every container.

On Claude Managed Agents with a self-hosted environment, that copy includes a value that must stay out. `ANTHROPIC_ENVIRONMENT_KEY` is the key generated in the Console on the environment page, and the orchestrator uses it to poll for work. It gives access to every session in the environment, so a container meant for one site would hold access to all of them.

The worker inside a per-session container runs on the work secret alone. The orchestrator takes `work.secret` from the claimed work item and injects it as `ANTHROPIC_WORK_SECRET`, leaving the environment key on its own side. This works with `ant` CLI 1.32.0, Python SDK 1.5.0, TypeScript SDK 0.125.0, Go SDK 1.72.0 or later.